# Decision guide: clients and transports for MCP in Java with Spring AI

After building the Spring AI Java weather server, a STDIO Model Context Protocol (MCP) server on protocol version 2025-11-25, you have several directions to go. Clients that support only 2026-07-28 cannot connect to that server.

**You want to write each client step yourself.** Create an `McpClient` by hand. You supply the launch command and transport, initialize, list and call tools, then close:

```java
var stdioParams = ServerParameters.builder("java")
  .args("-Dspring.ai.mcp.server.stdio=true", "-jar", "/ABSOLUTE/PATH/TO/PARENT/FOLDER/mcp-weather-stdio-server-0.0.1-SNAPSHOT.jar")
  .build();
var stdioTransport = new StdioClientTransport(stdioParams, McpJsonDefaults.getMapper());
var mcpClient = McpClient.sync(stdioTransport).build();
mcpClient.initialize();

ListToolsResult toolsList = mcpClient.listTools();
CallToolResult alert = mcpClient.callTool(
  new CallToolRequest("getAlerts", Map.of("state", "NY")));
mcpClient.closeGracefully();
```

**You want the clients created for you.** Choose the MCP Client Boot Starter. Start a new boot starter application with the `spring-ai-starter-mcp-client` artifact from the `org.springframework.ai` group. If your servers are already defined for Claude for Desktop, one property reuses those definitions:

```properties
spring.ai.mcp.client.stdio.servers-configuration=file:PATH/TO/claude_desktop_config.json
```

At application startup, auto-configuration reads that file and creates the MCP clients.

**You want a server reached over HTTP.** Study `starter-webflux-server` in the spring-projects/spring-ai-examples repository. It builds an HTTP-based MCP server with the WebFlux starter. To have it use Streamable HTTP, set:

```properties
spring.ai.mcp.server.protocol=STREAMABLE
```

**You want more than tools.** The same WebFlux example is the one to read. It defines and registers Tools (functions the LLM can call with user approval), Resources (file-like data that clients read) and Prompts (pre-written templates), all through Spring Boot auto-configuration.